# Office hours notes: a sandbox organization and a production organization

*Topic raised: a developer works in two organizations and runs the Anthropic Terraform provider against the Claude API in both.*

**The symptom.** After a morning in the sandbox, a production plan failed with this message:

```text
the configured credentials belong to organization 11111111-..., but the
provider is pinned to organization_id = 00000000-...; refusing to plan or
apply. Use credentials for that organization or update organization_id
```

**Finding the culprit.** The developer had exported a production token in `ANTHROPIC_AUTH_TOKEN` but had left a sandbox key in `ANTHROPIC_API_KEY`. The block named no `profile`, `api_key` or `auth_token`, and the API key variable is tried before the token variable, so the sandbox key was used. Setting `ANTHROPIC_PROFILE` wouldn't have helped. The named profile, the federation environment variables and the active profile follow both variables, in that sequence.

**Why nothing was touched.** Every provider block on the Claude API has to carry `organization_id` (cloud platforms use other arguments), and the provider compares it with the credentials' organization ahead of any plan or apply. The developer confirmed the pinned value on the Claude Console's Organization settings page. The output of `ant auth status` also shows the ID. An optional `workspace_id`, a `wrkspc_...` ID from the Console's Workspaces page, adds a workspace check.

**Choosing the remedy.** The message offers two. Here the pin was correct, so the stray variable was unset. Editing `organization_id` is for a pin that is actually wrong or a deliberate move.

**A caution about moving.** Changing organizations can produce `Resource belongs to another organization`, but nobody should count on that stop. When a plan proposes creating a resource again, applying it strands the original outside Terraform.